Mei-Ling has inherited a half-finished Claude Code plugin from a colleague who left no notes. It connects to outside services, and she needs to find out which actions those connections offer and exactly how each one is spelled.

The way to find out is a single command in Claude Code:

```bash
/mcp
```

MCP stands for Model Context Protocol, and an MCP server supplies tools that a plugin's commands and agents can call. The tool-usage reference in the plugin-dev toolkit's mcp-integration skill says that `/mcp` shows four things: all available MCP servers, the tools provided by each server, the tool schemas and descriptions, and the full tool names for use in configuration. A schema defines a tool's parameters. Mei-Ling can take a full name, such as `mcp__plugin_myplug_database__list_tables`, from that listing and put it in her plugin's configuration without guessing at the spelling.